**KeyError on `coordinate` in my left_click handler**

My Python code for the Claude API's computer use toolset (`computer_toolset_20260801`) reads `tool_input["coordinate"]` for every click, and it crashed on a call without that key. Isn't a position required?

**Answer:** It isn't. For the `left_click` member tool, `coordinate` is an optional input, and a call that omits it means a click at the current cursor position. Read it with `.get()` and handle the missing case:

```python
def click(coordinate=None):
    if coordinate is None:
        return "clicked at current cursor"
    x, y = coordinate
    return f"clicked at ({x}, {y})"

click(tool_input.get("coordinate"))
```

`tool_input` is the `input` of the `tool_use` block. This placeholder only returns text, so add the real mouse action to both branches.